**I don't send the wait tool in this request, so the async tool rules shouldn't apply to it. Right?**

Not necessarily. A Claude Messages API request counts as using async tools if it has any one of three things: the wait tool, a running result, or a late result. A running result is a `tool_result` block with `status: "running"`, and a late result is one that follows an earlier result of the same call.

Leaving out the wait tool therefore isn't enough when `messages` still hold a running or late result from earlier in the conversation. The reverse also holds: a request that has the wait tool uses async tools even when none of its results is running or late.